**Aborting an MCP tool's upstream call on cancel or after 30 seconds**

Two events stop an upstream API request in the pattern shown by the mcp-builder skill's Node/TypeScript v2 guide: 30 seconds passing, or the MCP client cancelling the tool call. The server's API helper covers both by handing `fetch` one combined signal:

```typescript
signal: AbortSignal.any([signal, AbortSignal.timeout(30_000)])
```

The timeout half comes from `AbortSignal.timeout(30_000)`. The cancellation half, `signal`, is supplied by the tool handler, which in v2 of the MCP TypeScript SDK reads it from `ctx.mcpReq.signal` and forwards it to the helper.